Every Monday, the lead developer of a furniture-assembly helper posts a short roster of the team's agents in chat: ID, name and model, nothing more. He has been deleting the other fields by hand.

The `--transform` flag of the `ant` CLI, the Claude API's command-line tool, reshapes a response before it prints. Its value is a path in GJSON path syntax, and `"{id,name,model}"` keeps exactly those three fields. On list endpoints the path runs against each item, not against the envelope that wraps the page, so there is no wrapper to reach through.

```bash
ant beta:agents list --transform "{id,name,model}" --format jsonl
```

```jsonl
{"id": "agent_011CYm1BLqPX...", "name": "Docs CLI Test Agent", "model": "claude-opus-5-6"}
```

One exception applies: `--format raw` makes the transform run against the pagination envelope. Agents are in beta, hence the `beta:` prefix.